**Q: I thought a skill was just one Markdown file. Mine needs a style guide and a Python checker. Is that a problem for a repo mounted in Claude Managed Agents?**

A skill is a directory, and it can hold reference files and scripts beside `SKILL.md`. The `cookbook-audit` skill shows the pattern:

```
.claude/skills/cookbook-audit/
├── SKILL.md
├── style_guide.md
└── validate_notebook.py
```

`SKILL.md` carries the name and description frontmatter followed by the instructions. `style_guide.md` is a reference file that the instructions point at, and `validate_notebook.py` is a script that the instructions run. Your style guide and checker fit the same way. Claude Managed Agents (beta `managed-agents-2026-04-01`) discovers such skills from the root `.claude/skills/` directory of a mounted GitHub repository, on Anthropic-hosted `anthropic_cloud` environments only.